A skill usage range in the Claude API stops just before its end day, which is excluded from the results. That end cannot fall later than today or more than 366 days after the start. Leaving it out makes it today, fixed at the moment the first page is served, so later pages in the same sequence use the same boundary. The query parameter is `ending_date` (UTC, YYYY-MM-DD), accepted only alongside `starting_date` on the beta endpoint `GET /v1/organizations/analytics/skills`, which Claude Enterprise organizations call with a `read:analytics` key.